**Q: How does an added Docker Compose host get its token for our MCP tunnel, and where should I put it?**

In Claude Enterprise, ask someone with the Owner or Primary Owner role for a connect token named for this particular host. Save it as `data/connect-token`, with mode `0400` and with owner and group `65532`. Run this from the deployment directory:

```bash
(
  sudo -v && printf 'Connect token: ' && read -rs TOKEN; echo
  [ -n "$TOKEN" ] && printf %s "$TOKEN" |
    sudo install -m 0400 -o 65532 -g 65532 /dev/stdin data/connect-token &&
    sudo ls -l data/connect-token
)
```

The snippet prompts for the token with `read -rs TOKEN` and pipes the value to `install`. Look at the final listing to confirm that it worked: it should show the current time and a size above zero.